Consistency matters to the maker of a debate-practice app: once a backup model has taken over a sparring session, she wants that same model to argue the remaining rounds.

Her app uses server-side `fallbacks` on the Claude API together with message threads, a Messages API beta (header `message-threads-2026-08-12` on every request) that keeps conversations on the server. Since a thread keeps one model and doesn't store a fallback model's response, switching means opening a new thread:

1. Find the `fallback_message` entry in the response's `usage.iterations` and read the model it names.
2. Set `model` to that model.
3. Omit the `fallbacks` field.
4. Send the full conversation from her own copy, with `system`, `tools` and `"thread": {"type": "create"}`.

Later continue requests on this thread should also omit `fallbacks`, because adding it midway returns a 400 `thread_fingerprint_mismatch`.